**Our Claude Platform org is on the old zero data retention setup. Does that change how we attach a customer-managed key?**

It adds two actions. In an organization with legacy zero data retention (Legacy ZDR), the **Encryption key** setting is hidden at first. On the Data retention page of the Claude Console, select the workspace and then select **Standard data retention**, which makes the setting appear. Choose your customer-managed encryption key (CMEK), such as an Azure Key Vault key, and click **Save**. You then have to click **Accept** on the data retention terms.

CMEK on Claude Platform needs a workspace that retains data. Attaching the key can't be undone, and you can't remove it from the workspace or replace it.